**The check title "No classifier result counts on this commit"**

**No classifier result counts on this commit** is a title that the **Claude Approvals** check can show on a GitHub pull request from a fork. The title is the text beside the check's name, and it gives the approval status. This one can appear for policy rules that use a classifier, such as Code Review or a custom classifier, while no maintainer has vouched for a commit. A maintainer is someone with write access, and until one vouches, Claude Approvals counts no classifier's answer on the fork's pull request.